**Letting customers keep retained conversations in their own storage**

The largest subscriber to a restaurant inventory app asks where the retained prompts and replies from the app's Claude assistant end up, and whether they could land in storage under the subscriber's control. The app's maker calls Claude through Amazon Bedrock.

Enterprise Frontier Safeguards (EFS) fits this request: it keeps retained prompts and responses in storage that the customer controls. A company serving Claude to its own customers through Amazon Bedrock can offer it by becoming an EFS platform, and those customers are called end customers. The app's maker applies for the platform role, waits for Anthropic's approval, enrolls its AWS account and onboards each eligible end customer separately. This applies only to the models that EFS covers, and EFS must not be used for traffic that includes protected health information.